**How does Claude know whom to charge?**

*New to this. I'm posting to `/v1/chat/completions` with a linked customer's bearer token and nothing else that identifies them. Did I forget something?*

Nothing is missing. With Linked billing in the Claude Platform OAuth beta, each customer's OAuth access token can bill only that customer, so the token settles the question by itself on `/v1/chat/completions` and on `/v1/messages`. You can leave out the `anthropic-user-profile-id` header, and `billing_policy` isn't needed either.

Send the token in the `Authorization` header without an `x-api-key` header. One exception to remember: requests that use billable code execution can't bill a customer and must go out as your operator service account.